After you have created a vault (Anthropic's managed credential store) and added credentials to it, a Claude Managed Agents (beta) session still needs to be told to use it. Making that link gets you runtime substitution of secrets and automatic renewal of OAuth tokens ahead of their expiry, both performed by Anthropic. The link is made when the session is created, by listing the vault's ID in the `vault_ids` field, as in `vault_ids: ["vlt_..."]`.